**Comparison: daily and weekly recurring meetings in the Zoom REST API**

The Meeting Automation guide in the Zoom plugin for Claude (a partner-built plugin in Anthropic's knowledge-work-plugins repository) gives two examples of recurring meetings. Both post to `https://api.zoom.us/v2/users/me/meetings`, and both set the top-level `type` to 8, which means a recurring meeting with a fixed time. They differ in the `recurrence` object, which describes the pattern.

| | Daily example | Weekly example |
|---|---|---|
| Topic | Daily Standup | Weekly Team Sync |
| `recurrence.type` | 1 (daily) | 2 (weekly) |
| `repeat_interval` | 1 (every day) | 1 |
| Day selection | none shown | `weekly_days: '2,4'` |
| End of series | `end_times: 90` | `end_date_time: '2024-12-31T00:00:00Z'` |

Two fields share the name `type`. The outer one marks the meeting as recurring, while the one inside `recurrence` chooses between daily and weekly. The frequency comes from `repeat_interval`.

The examples also stop in different ways. The daily series ends after a count of occurrences, 90 in this case, given in `end_times`. The weekly series ends by date, given in `end_date_time`.

Only the weekly example picks days. Its `weekly_days` value is a string of day numbers separated by commas, and the numbering starts with Sunday as 1 and Monday as 2. The string `'2,4'` therefore selects Monday and Wednesday.

```javascript
// Daily
recurrence: {
  type: 1,
  repeat_interval: 1,
  end_times: 90
}

// Weekly
recurrence: {
  type: 2,
  repeat_interval: 1,
  weekly_days: '2,4',
  end_date_time: '2024-12-31T00:00:00Z'
}
```